**Our cloud team delivers the bucket next week. Any harm in requiring customer-owned storage today?**

Yes, it would block your colleagues, so wait for the bucket. Under Enterprise Frontier Safeguards (EFS, in beta on Claude Platform), the **Policy for new workspaces** should require only what's already in place. If it demands a bucket you haven't added, or a key you haven't registered, nobody in the organization can create a workspace that keeps Sealed Safety Data. That term means prompts, responses, and model reasoning, encrypted in Anthropic's format.

Work in this order on the Claude Console's Data retention page, with **Organization** selected. Add the bucket first; workspaces can use it once **Test setup** passes. Register any customer-managed key under **Encryption keys**. Only then add the requirement to the policy.